# Decision Guide: Matching a Question to an Anthropic Economic Index Tool

The Anthropic Economic Index plugin lets Claude query the Anthropic Economic Index, a public dataset measured from Claude conversations that records Claude usage by country, occupation, and task. Questions about the data tend to concern either places or work, and the plugin has tools for each.

**Is the question about a country?** Two tools deal with countries: `econ_index_list_countries` and `econ_index_get_usage_by_country`. They correspond to the plugin's country profiles.

**Does it concern a subregion?** Subregions have a parallel pair, `econ_index_list_subregions` and `econ_index_get_usage_by_subregion`, matching the subregion profiles that the plugin provides.

**Should regions be set against each other?** Side-by-side regional comparisons of Claude usage belong to `econ_index_compare_regions`.

**Is the interest in jobs or tasks rather than places?** Occupation and task breakdowns are the domain of `econ_index_get_occupation_usage` and `econ_index_list_top_work_tasks`.

| Topic of the question | Tools |
|---|---|
| Countries | `econ_index_list_countries`, `econ_index_get_usage_by_country` |
| Subregions | `econ_index_list_subregions`, `econ_index_get_usage_by_subregion` |
| Regional comparison | `econ_index_compare_regions` |
| Occupations and work tasks | `econ_index_get_occupation_usage`, `econ_index_list_top_work_tasks` |

When a question is about the whole world, the plugin also supplies worldwide usage patterns, and its tool set includes `econ_index_get_global_usage`. Whichever branch applies, the plugin is read-only.